**The Skill tool and built-in slash commands in Claude Code**

The Skill tool became the model's route to built-in slash commands in Claude Code 2.1.108 (April 14, 2026). Through that tool, the model could both discover built-in commands and invoke them. The examples named for the release were `/init`, `/review`, and `/security-review`, all of which are commands built into Claude Code.